The director of a summer AI safety fellowship has fifteen fellows arriving, and each will need to call Claude. Her first idea is to have every fellow ask Anthropic for free credits individually.

Anthropic recommends a different approach for research programs with many researchers and collaborators. She sets up a single account that represents the whole fellowship, then submits an application to the External Researcher Access Program at https://forms.gle/pZYC8f6qYqSKvRWn9. The program provides free API credits for AI safety and alignment topics that Anthropic considers high priority.

If the application is approved, Anthropic allocates the credits to a single Claude Console organization ID. The director can then distribute them flexibly among the fellows, which suits a cohort whose projects need very different amounts of API usage.